**Design note: file transfer with managed MCP servers in Claude Desktop on 3P**

Claude Desktop on 3P (third-party deployments) treats each direction of file transfer with a managed MCP server as its own setting. Both keys are booleans, both date from version 19.28495.0, and both cover the `http` entries of the `managedMcpServers` list.

Outbound transfer is `mcpFileUploadsEnabled`, which lets Claude send a session's files to servers that accept uploads. Inbound transfer is `mcpFileDownloadsEnabled`, which saves the files that a server's tools return so that Claude and the user can open them.

Host limits differ by direction. An upload goes to the server's own host or to a host that `allowedEgressHosts` names with no wildcard. A download comes from the server's host or from one that sessions may reach under `allowedEgressHosts`.

The risks differ as well. A server can keep an uploaded file. With a download, Claude reads content that the server chose, and a hostile server can hide instructions inside it.

Consent follows one pattern in recent versions: the app asks before the first file to or from each server, and tool policy and permission mode decide after that. For uploads, local Code sessions also ask about files outside their folders, except in Bypass permissions.

Google Drive needs extra attention. Administrators who want to stop people saving Claude's files to Google Drive block `*create_file`. A file carried inside a tool's answer, as Google Drive and Microsoft 365 do it, is saved at any value of the download key.